**Default address and port of the Claude apps gateway**

With no address or port configured, the Claude apps gateway binds to `0.0.0.0` on port `8080`. Changing either means setting `host` or `port` in the `listen` block of `gateway.yaml`. A gateway that terminates TLS on its own needs paths to PEM files, given in that block as `tls.cert` and `tls.key`; both fields are optional otherwise. Since `0.0.0.0` isn't loopback, `public_url` must be set too.

```yaml
listen:
  port: 8443
  public_url: https://gateway.example.com
  tls:
    cert: /path/to/cert.pem
    key: /path/to/key.pem
```